A plant-identification app uploads phone photos exactly as captured, and gardeners wait noticeably before Claude begins its answer. Images are part of the input to a Claude API call, and every uncached input token adds to time to first token on each call that sends it. Sending images at the resolution the task needs is one way of trimming that input.

The right resolution follows from the job. Naming a common houseplant may tolerate a smaller picture than spotting tiny marks on a leaf. The developer should read the Vision documentation for current image limits, resize photos before sending them, time the change and compare identification accuracy on an eval. Smaller images alter what the model sees, so the resolution to keep is one at which the answers still pass.